**Why the word "adaptive" means different work on different Claude surfaces**

Adaptive thinking is the mode in which Claude determines whether to think before answering and how much. Whether a developer requests it, receives it automatically or can't name it depends on the route to Claude. A thinking setting written for the Messages API therefore needs a fresh look whenever it moves.

On the Messages API, the mode is a value in the request: the `thinking` field takes a `type` of `"adaptive"`. Claude Fable 5.2 and Claude Haiku 5.5, among other models, accept that value there.

OpenAI SDK compatibility is stricter about this one value. A request that sends `"adaptive"` through it is refused with a 400 error. A developer who uses that endpoint has to choose from the values that its own documentation lists as working, rather than copy the Messages API setting across.

Claude Managed Agents removes the question from the developer's hands. An agent has no `thinking` field, so a Messages API setting can't be transferred into it, and Managed Agents turns on adaptive thinking by itself. The one departure involves Claude 4.5 models, such as Claude Opus 4.5 and Claude Haiku 4.5. Agents on those models run with extended thinking, meaning that Claude thinks against a token budget, and Managed Agents keeps that budget fixed.

Consider a team with one Messages API request for Claude Haiku 5.5 that contains `"adaptive"`. Sent through OpenAI SDK compatibility, the value causes an error. Rebuilt as a Managed Agents agent on the same model, the workload gets adaptive thinking with nothing to configure. Rebuilt on Claude Haiku 4.5, it gets extended thinking instead.